**`/fast on` in the Claude Code VS Code extension tells me my organization has disabled fast mode, yet it works in my terminal. What's going on?**

That pattern matches an organization that has set `fastModePerSessionOptIn` in managed settings. The key makes people run `/fast` in every session instead of relying on a saved `fastMode: true`, and Owners on Team or Enterprise plans can roll it out to the whole organization through server-managed settings.

When it comes from managed settings, Claude Code refuses `/fast on` anywhere other than an interactive terminal session and shows the message you saw. The refusal applies to the VS Code extension, to non-interactive mode, and to cloud sessions. To use fast mode under this policy, run `/fast` from an interactive terminal session.